Error `30308`, which goes with the message `Pincode is not found`, is listed in the Zoom plugin's Cobrowse runbook as a common symptom of a wrong PIN source in Zoom Cobrowse. The runbook says the user-facing PIN should come only from the customer SDK's `pincode_updated` event and that the agent must join with that PIN, so this error commonly signals that some other value was used.